**First week as org admin on Claude Platform. What do I need ready before making a "Research" workspace, and where's the form?**

You need only a name and a color choice. In the Claude Console:

1. Open the Workspaces page at `platform.claude.com/settings/workspaces`.
2. Click **Create workspace**. This takes you to `platform.claude.com/settings/workspaces/new`.
3. Type the name, "Research" in your case, and select a color, which serves for visual identification.
4. Click **Create workspace** again to finalize.

Only organization admins can do this, so your role qualifies. By default an organization can have up to 1,000 workspaces, not counting archived ones or the default workspace.